Does letting Claude reason before it answers require the preview client? A developer of a spreadsheet formula debugger in Rust assumed so, and began rewriting imports and hunting for an opt-in header name.

That rewrite isn't needed. Extended thinking in the Claude API Rust SDK uses the regular module: `ThinkingConfigAdaptive`, `ThinkingDisplayMode`, `OutputConfig`, `EffortLevel` and `ContentBlock` all live in `anthropic::types::messages`. The SDK as a whole is in beta, but a request with adaptive thinking uses neither `client.beta()` nor `add_beta()`:

```rust
use anthropic::types::messages::{
    EffortLevel, MessageCreateParams, MessageParam, OutputConfig,
    ThinkingConfigAdaptive, ThinkingDisplayMode,
};

let params = MessageCreateParams::new(
    "claude-opus-5-6",
    [MessageParam::user("Why does this lookup return the wrong row?")],
    16000,
)
.thinking(ThinkingConfigAdaptive::new().display(ThinkingDisplayMode::Summarized))
.output_config(OutputConfig::new().effort(EffortLevel::High));
let message = client.messages().create(params).await?;
```

The example targets Claude Opus 5.6. Models differ in the thinking and effort settings that they accept.